Two tickets land on the same engineer at a seed-catalog company: swap the in-house certificate authority (CA) for a new one, and fix a mistyped domain on Claude's connection to the stock database. She knows that each job needs the certificate step turned on for one Argo CD sync, but she isn't sure which sync.

Her deployment is the MCP tunnel stack in Claude Enterprise, running with her own CA and `setup.skip: true`. For the new CA, `setup.skip: false` belongs on the sync in the "Replace your own CA" procedure. For a new tunnel ID or domain, it belongs on the sync that corrects a wrong MCP tunnel domain or ID. Each is one full sync, and `setup.skip` goes back to `true` afterward. Timing matters because the setup component can't check a CA or domain against the tunnel, so a run after such a change can hand pods an untrusted certificate.